A technician's daughter is helping with the family air conditioning business's website. She has the customers' real questions collected and needs to know how each answer should be laid out.

The content rewrite guide of the seo-ai-visibility skill, in Anthropic's small-business plugin, gives three steps for question pages: short answer first, then the detail, then mark the section up as `FAQPage` schema, the markup that labels content as frequently asked questions. The markup is justified because the content genuinely is a FAQ. One of the guide's examples shows the order:

```
## How fast can you get here in an emergency?

Usually within 2 hours during business hours, same day outside them. If
we can't make it in that window we'll say so on the phone rather than
leave you waiting.
```

The timing comes in the first sentence, and the explanation follows it.